# Troubleshooting: path errors in a Claude Code plugin

Path failures in a Claude Code plugin can come from where the plugin is loaded or from how a path is written. The two entries below cover one case each. `${CLAUDE_PLUGIN_ROOT}` is the variable used to write paths inside a plugin.

## Shared files disappear after install

**Symptom:** The plugin runs correctly when loaded from source with `--plugin-dir`. Once installed, it fails with errors about a path like `../shared-utils`.

**Cause:** An installed plugin doesn't run from its source directory. Claude Code makes a copy in its cache and loads that copy, so a reference that climbs out of the plugin's own directory finds nothing there.

**Fix:** Bring the shared files into the plugin directory, or place a symlink inside the plugin directory and reference the files through it.

## A hook script breaks on Windows

**Symptom:** A hook script written for backslash paths receives `${CLAUDE_PLUGIN_ROOT}` in the first form below instead of the second:

```text
C:/Users/you/...
C:\Users\you\...
```

**Cause:** When Git Bash is installed on Windows, it runs shell-form hooks by default. Bash treats a backslash as an escape character, so Claude Code passes forward slashes to any hook that runs through Git Bash. The forward-slash form is accepted by Bash builtins, by MSYS tools, and by native Windows binaries. The failure comes from a script that expects backslashes.

**Fix:** If the script needs backslashes, change the hook to a form that keeps native paths. There are two:

* An exec-form hook, which takes an `args` array and spawns the process directly.
* A hook that sets `"shell": "powershell"`.